Ibrahim prototyped a weekday report job against Anthropic's API. His employer, a hardware distributor, is now deciding between AWS and Google Cloud, and his manager asks how much of the request must be rewritten.

Very little of it changes. The sample Create Deployment calls for Claude Managed Agents (beta) use one JSON body on all three platforms, along with `anthropic-version: 2026-10-21` and `anthropic-beta: managed-agents-2026-04-01`. Only the URL, authentication and workspace identification differ:

- **Direct Claude API:** `https://api.anthropic.com/v1/deployments`, with `Authorization: Bearer $ANTHROPIC_API_KEY` and no workspace named.
- **Claude Platform on AWS:** `https://aws-external-anthropic.$AWS_REGION.api.aws/v1/deployments`, with SigV4 signing and the workspace in the `anthropic-workspace-id` header.
- **Google Cloud (Anthropic managed):** a `claude.googleapis.com` URL with the workspace ID in its path (`/workspaces/$ANTHROPIC_GOOGLE_CLOUD_WORKSPACE_ID/invoke/v1/deployments`), with a bearer token from `gcloud auth application-default print-access-token`.

Ibrahim can keep the code that builds `agent`, `environment_id`, `initial_events`, `name` and `schedule`, and put those three differences in per-platform settings.